New logins can fail with an out-of-seats error even after an admin has corrected a Google Workspace SSO/SCIM email mismatch in a Claude Enterprise plan or a Console organization that uses SCIM provisioning. The cause may be leftover accounts with the incorrect email holding every contracted seat. Claude's Support team can deprovision them on request to release the seats, and the affected people may then need a new invitation or re-provisioning under their corrected address. These wrong-email seats are known as ghost accounts.